Four jobs are split across four locations in Anthropic's Browser Automation Demo (claude-quickstarts, `browser-use-demo`). Extracting the DOM, finding elements and manipulating forms are done by JavaScript utilities in `browser_tool_utils/`. Calling the API and handling what comes back is the work of the sampling loop in `loop.py`. The chat interface is defined in `streamlit.py`, and the full set of browser actions lives in the main tool file, `browser.py`.